**Q: I put `Bash(git push *)` in `disallowedTools` on my Claude Code subagent so it couldn't push. Now it can't run any shell commands at all. Bug?**

That is the expected behavior. In a subagent's frontmatter, `disallowedTools` denies whole tools. An entry that carries a specifier in parentheses, like `Bash(git push *)`, does not narrow the denial to matching commands, so your subagent lost all of Bash.

```yaml
---
name: code-reviewer
description: Reviews code for quality and best practices
disallowedTools: Bash(git push *)
---
```

The file above removes Bash completely. The field takes the same format as `tools`, either a comma-separated string or a YAML list. Its entries are subtracted from the tool list, whether the subagent inherited that list or you specified it with `tools`.